**Q: With matter workspaces on, where do handbook-updates outputs go, and can it read my other matters?**

When matter workspaces (separate folders and context per matter) are enabled, the `handbook-updates` skill in Anthropic's employment-legal plugin tells Claude to load the active matter's `matter.md` for matter-specific context and overrides. Outputs are written to that matter's folder:

```
~/.claude/plugins/config/claude-for-legal/employment-legal/matters/<matter-slug>/
```

As for other matters, the skill instructs Claude never to read another matter's files unless `Cross-matter context` is `on`. These rules apply only when workspaces are enabled under `## Matter workspaces` in the practice-level CLAUDE.md. They are disabled by default for in-house users, in which case practice-level context is used.